Whenever the firmware team at a smart-thermostat maker revises its release checklist, one developer has to remember to upload the revised skill for the team's agent. The same files already live in the team's GitHub repository next to the code, where they get reviewed like everything else, and the uploaded copy keeps drifting behind.

Claude Managed Agents offers a second route. Besides being uploaded, skills can be loaded from the codebase in a GitHub repository. The skills go in the `.claude/skills` directory at the repository's root, and they are discovered when a session starts. For this team, the checklist skill can stay in the repository as a version-controlled file that the normal review process covers, with no separate upload of that skill to keep in sync.